**Using one SSH client for every host in Claude Desktop**

To have all Claude Desktop SSH remote sessions connect with the same client, an administrator chooses `system-openssh` for the OpenSSH client on the device or `builtin` for the client built into the app. Choosing `auto`, or choosing nothing, keeps the platform's default. Spelling matters, since an unrecognized value results in the built-in client. These values belong to the `sshTransport` setting, available in Claude Desktop 1.52386.0 or later.